**Naming trusted hosts beats naming unwanted ones**

A developer securing web search and web fetch in Claude Managed Agents (beta) can either list what to keep out or list what to let in. Keeping out covers the listed hosts with their subdomains and nothing more, so a mirror, a cache, a web archive or an unlisted related domain remains a route for identical content. That approach is `blocked_domains` (`blockedDomains` in Java and PHP, `BlockedDomains` in C# and Go). Letting in just the trusted hosts is the recommended choice for security, and its field is `allowed_domains`.